The policy-monitor sweep in the privacy-legal plugin of Anthropic's claude-for-legal GitHub repository reads triage results whose outcome is PIA REQUIRED or PROCEED, where PIA stands for Privacy Impact Assessment. It extracts what was approved and any imposed conditions that imply a public commitment, for example "disclosure to affected parties required before launch". It flags approved practices that the privacy policy does not cover and conditions that require policy language.